**Q: Response got cut off midway. How to resume on Claude 4.6+?**

Ask for the continuation in a user message. Sending the partial text back as the final assistant turn is prefill, which returns a 400 error on Claude 4.6 and later models and Claude Mythos Preview. Include the final text of the interrupted response so Claude knows where it stopped, substituting it for the placeholder:

```text
Your previous response was interrupted and ended with `[previous_response]`. Continue from where you left off.
```

The same pattern covers finishing a partial completion or extending an earlier generation. There is a simpler path in one case: when you are handling an error or an incomplete response and a fresh attempt does not hurt the user experience, retry the request.